**`VectorDB.search(query, k=5, similarity_threshold=0.75)`**

`search` is the retrieval method of the Python `VectorDB` class in the Claude Cookbook guide "Classification with Claude". It embeds the query with VoyageAI's `voyage-2` model (or reuses a cached embedding), scores every stored vector with a dot product, and orders the scores from highest to lowest. The method returns at most `k` examples whose similarity reaches the threshold, each a dict with `metadata` and `similarity` keys. If no data has been loaded, it raises a `ValueError`.

```python
def search(self, query, k=5, similarity_threshold=0.75):
    query_embedding = None
    if query in self.query_cache:
        query_embedding = self.query_cache[query]
    else:
        query_embedding = self.client.embed([query], model="voyage-2").embeddings[0]
        self.query_cache[query] = query_embedding
    if not self.embeddings:
        raise ValueError("No data loaded in the vector database.")
    similarities = np.dot(self.embeddings, query_embedding)
    top_indices = np.argsort(similarities)[::-1]
    top_examples = []
    for idx in top_indices:
        if similarities[idx] >= similarity_threshold:
            example = {
                "metadata": self.metadata[idx],
                "similarity": similarities[idx],
            }
            top_examples.append(example)
            if len(top_examples) >= k:
                break
    self.save_db()
    return top_examples
```